While reviewing a teammate's cancellation code for anthropic-sdk-typescript, Leila sees that each abort listener is registered to fire a single time, and the teammate assumes this is enough cleanup. She also sees an async function that simply returns when the caller cancels.

The repository's CLAUDE.md addresses both. Listeners should be added with `{ once: true }` and also removed when the work finishes, because `once` only removes a listener if the signal actually aborts. After a request that completes normally, the listener would otherwise stay on the signal.

Returning early on abort is listed as a separate mistake. An async function calls:

```ts
signal.throwIfAborted();
```

Only an async generator returns quietly on abort. Leila asks for explicit removal of the listener at the end of the work and for `signal.throwIfAborted()` in place of the early return.